**Same compaction setup for direct calls and hosted agents?**

*We have a Messages API chatbot and a separate Managed Agents workflow. I expected both to trim long histories alike, but only the agent does. Why?*

The two products handle compaction (replacing older context with a summary) differently, and it is in beta on both. Managed Agents always has it on and compacts the session's conversation history so that it fits the context window. The Messages API compacts only after you opt in, by putting a `compact_20260112` edit in `context_management.edits` and sending the `compact-2026-01-12` beta header. With the Python SDK:

```python
client = anthropic.Anthropic()

response = client.beta.messages.create(
    betas=["compact-2026-01-12"],
    model="claude-opus-5-6",
    max_tokens=16000,
    messages=[{"role": "user", "content": "Help me build a website"}],
    context_management={"edits": [{"type": "compact_20260112"}]},
)
```

With this edit, your chatbot's requests start compacting at 150,000 input tokens by default.